**Q: Which request bodies does my client code have to change before self-hosted Claude Managed Agents goes from 0.16.0 to 0.20.0?**

From the 0.16.0 changes, two payloads:

| Old payload | Replacement | What happens otherwise |
| --- | --- | --- |
| `user.define_outcome` event | The task in a `user.message` | The event returns a `400` error |
| A number for a memory store's `access` | `read_only` or `read_write` | The client gets the other permission, with no error |

Outcomes became unavailable in releases after 0.16.0. Let any open outcomes finish before you upgrade, because those still open get no verdict. The `access` numbers swapped meanings in those same releases, which is why the named values are the fix. The 0.17.0 and 0.18.0 changes also apply to a 0.16.0 deployment, so review those for your clients too.